Launch Radar, the launch-triage Managed Agent template in anthropics/claude-for-legal, classifies risk using the calibration in the user's plugin configuration. Its README warns: "If your calibration is stale, so is the triage." New product lines, new regulators, new geographies and new third-party dependencies all need to land in the calibration before the radar can route launches on them.